**Briefing for Administrators: Identity and Access in Claude Tag**

*What it is.* Claude Tag is Anthropic's product for tagging Claude in Slack. When someone types @Claude, it reads the thread, grasps the full context and reacts in real time.

*Who can get it.* Claude Enterprise customers and Claude Team customers, in Slack.

*How it connects to tools.* Tools that have an API are configured using Agent Identity. With that in place, Claude can query a system, act in it and report back in the Slack thread where the work is going on. The configuration falls to admins, who set up access once; after that, everyone else only has to type @Claude.

*Whose account it uses.* Claude acts under its own identity in the organization's systems. It holds an account of its own and does not run on a borrowed login. Anthropic presents this under the heading "Customizable identities for granular governance."

*What gets recorded.* Each use of a credential is logged. According to Anthropic, this means the question "what did Claude do, and who asked for it?" always has an answer.

*How access is scoped.* Claude is added per channel, and admins determine which tools it can reach and read. Two patterns are available:

- keeping a sensitive connector inside a single private channel;
- enabling broader access for specific tools and resources.

*How to change the setup.* Access decisions are not fixed at installation. Admins can adjust them at any time from the admin console.